# The shape of the `thinking` object, and a model with no off setting

The `thinking` parameter of a Claude API request is a JSON object whose `type` selects how the model thinks. Two questions decide whether a given object is valid: whether the model accepts that type, and whether the type accepts the other fields in the object.

The types that turn thinking off take no companions. Written correctly, they are just these:

```json
{"type": "disabled"}
```

```json
{"type": "between_tools"}
```

The second is accepted only by Claude Sonnet 5.5, where it replaces `"disabled"`. Placing `display`, `budget_tokens`, or `block_binding` in either object makes the request fail with a 400 `invalid_request_error`.

A well-formed object can still be wrong for the model. Claude Mythos Preview always thinks, so even a bare `{"type": "disabled"}` draws a 400 `invalid_request_error` from it, with this text:

```text
"thinking.type.disabled" is not supported for this model. Thinking defaults to adaptive mode when not specified; use "thinking.type.enabled" with "budget_tokens" for extended thinking.
```

The message lays out what Claude Mythos Preview offers. A request with no `thinking` parameter gets adaptive mode, the default. A request that wants extended thinking uses type `"enabled"` together with `budget_tokens`. This is where `budget_tokens` differs between types: it accompanies `"enabled"` on Claude Mythos Preview, and it is an error beside `"disabled"` or `"between_tools"`.

A developer who sent `"disabled"` to Claude Mythos Preview fixes the request by leaving out `thinking` and lowering effort, the level set in `output_config.effort`.